Heidi lets anyone on its team draft product components, marketing collateral or deck material from Claude Code, using the company's design system as reference, according to co-founder and CEO Dr. Thomas Kelly. In "The Claude Code guide for startups" (August 20, 2026) he attached a condition: "AI that touches the product must clear a much higher bar, which Claude Code helps us meet with more precision."